The Value tab of Claude Code analytics summarizes usage and cost data so that an organization can see at a glance what Claude Code is returning to it. It presents three figures: estimated productivity lift, cost per commit and estimated annual value. On Team and Enterprise plans, it is one of the two tabs under Analytics > Claude Code, the other being the Usage tab.